`/sc-theme-review` is an audit command in the StoreConnect Agent Skills plugin on the Claude marketplace. It takes a single target, which may be a theme path, a template or a page URL, and returns findings that are ranked and verified. Its description refers to the `storeconnect-theme-review` skill for the check catalog and the severity rubric.